The redirect trigger is the auto-disable rule that applies when a Claude Managed Agents webhook endpoint answers Anthropic's POST with a `3xx` status. Anthropic never follows redirects. The endpoint is disabled on the very first attempt, that response is not retried, and `disabled_reason` becomes `auto-disabled: endpoint URL returned a redirect (3xx)`. Register the final URL that handles the request directly. The endpoint can be re-enabled from the Console, though events emitted in the meantime are not replayed.